**How to investigate a slow start in an interactive Claude application**

Users of your tutoring app say the screen stays blank too long after they send a question. These steps tie that complaint to something you can measure.

1. **Name the metric.** The blank interval corresponds to time to first token (TTFT): the time a language model needs, once it has received a prompt, to generate the opening token of its output. The lower the figure, the sooner the reply begins.

2. **Know what the "token" is.** A token is the smallest individual unit a language model handles. It may be a word, a subword, a character, or, with Unicode, a byte, so the first token is not necessarily a whole word. How many characters one token covers in Claude varies with the model and the language. The student's question is itself encoded from characters into tokens before Claude processes it. You rarely see this while working with plain text, but it matters once you look at exact inputs and outputs.

3. **Confirm that the metric fits the product.** TTFT signals responsiveness, and it counts most where people expect quick initial feedback: chatbots, real-time systems, and interactive applications such as this tutor.

4. **List the possible influences.** Four factors can move TTFT: the size of the model, the capabilities of the hardware, network conditions, and the complexity of the prompt.

5. **Change one factor at a time.** Send a simple prompt and a complex one to the same model over the same network. Then hold the prompt fixed and try another network, and after that another model. Record TTFT for each run so that any difference points to a single factor.